`/v1/experimental/generate_prompt`, `/v1/experimental/improve_prompt`, and `/v1/experimental/templatize_prompt` made up the experimental prompt tools APIs on Claude Platform, which generated, improved, and templatized prompts. Anthropic announced on July 17, 2026, that they would be retired on August 17, 2026, together with the legacy Workbench in the Claude Console. The announcement said that requests to any of them would return an error after removal.